**Q: I've been assuming every "get" tool in Claude's Amplitude connector starts with `get_amp_`. Is that correct?**

No. Only three of the nine "get" tools on the Amplitude connector's Claude marketplace listing use that exact prefix: `get_amp_session_replay_info`, `get_amp_taxonomy` and `get_amp_user_data`.

Another three spell out the product name after the verb: `get_amplitude_agent_analytics_info`, `get_amplitude_charts` and `get_amplitude_context`.

The last three carry neither form of the name: `get_data_warehouse_destinations`, `get_from_url` and `get_session_replay_timeline`.

Two of the nine mention session replay, and they follow different patterns: `get_amp_session_replay_info` includes `amp`, while `get_session_replay_timeline` does not. Filtering the connector's tool names on `get_amp_` alone would therefore miss six of its "get" tools.